**After I tear down my self-hosted sandbox, does the Claude Managed Agents session transcript go away by itself?**

No. Sessions in Claude Managed Agents are stateful resources, and their transcripts persist until you delete them. Self-hosted sandboxes (in beta) move tool execution into your infrastructure, but Anthropic keeps running the agent, and tool inputs and outputs still flow to Anthropic's side so that the model can receive results.

Self-hosted sandboxes are not eligible for zero data retention (ZDR). The single exception is self-hosted Managed Agents under Legacy ZDR. Note the wording of that exception: self-hosted Claude Managed Agents refers to running the whole Managed Agents service on your own infrastructure, not only the sandboxes. If you want a transcript gone, you have to delete it yourself.